**Why a first pass may include an uncached baseline**

Timing a single representative Claude API request shape over and over, cold and then cached, shows seconds only. That timing is enough to keep caching and fold it into the baseline (the reference setup) before models, effort levels and thinking settings are swept, but caching must face the eval as well. So when the experiment is what enabled caching, one uncached baseline runs in the first pass. A measured latency search handles caching this way, ahead of the model sweep.